Refusals and token limits can both interrupt a streamed Claude API turn while tool arguments are being written. After a `refusal`, the call may end mid-input and must not be run. After `max_tokens`, the leftover input can parse without error in Python even though part of it is missing, and the fix is a retry with a larger `max_tokens` value. In either case the response can still contain a `tool_use` block, so a manual loop reads `stop_reason` before acting on it.